**Bio-Research plugin workflows: literature review and drug discovery**

The Bio-Research plugin from Anthropic describes a Literature Review workflow and a Drug Discovery workflow among its common uses. Literature Review searches the literature database for papers, reaches full text through journal access, and creates figures with the scientific illustration tool. Drug Discovery searches the chemical database for bioactive compounds, turns to the drug target database for target prioritization, and reviews clinical trial data.